`StreamError::Event`, with the full path `anthropic::StreamError::Event`, identifies one specific failure in the Claude API Rust SDK: an API error that happens in the middle of a stream. It offers a `kind()` method. No retry by the SDK follows such an error, because the SDK does not retry any stream after it starts. An application that streams with `create_stream()` looks for this name to recognize the case.